**easel**

easel is a built-in mod for Claude Code, added in version 2.1.330, that draws charts. It produces a chart when the user asks for one, and it also draws charts under MCP metrics results. The mod runs on macOS and Linux. It is offered on the Pro and Max plans and, where available, on Team and Enterprise. Its automatic charts can be turned off in `/config`.